Alongside every chat, a bicycle-repair assistant maintains its own array of turns and its own variable for the latest response ID, and the copies sometimes drift out of step. The developer needs both values for an "export this chat" link and a debug panel.

The SDK helper for message threads already tracks them. Message threads are a Claude API beta (header `message-threads-2026-08-12`): the server keeps the conversation, and each later request sends the new messages with the `id` of the previous response. The helper exposes the full conversation and the `id` that the next turn continues from:

| SDK | Full conversation | Response `id` to continue from |
| --- | --- | --- |
| Python, Ruby | `thread.messages` | `thread.previous_message_id` |
| TypeScript | `thread.messages` | `thread.previousMessageId` |
| C# | `thread.Messages` | `thread.PreviousMessageID` |
| Go | `thread.Messages()` | `thread.PreviousMessageID()` |
| Java | `thread.messages()` | `thread.previousMessageId()` |
| PHP | `$thread->messages()` | `$thread->previousMessageId()` |